An IT lead, Grace, has been emailing two hundred engineers a list of environment variables to set and commands to approve before using Claude Code. Half of them miss a step, and no two laptops end up alike.

To deploy Claude Code across an organization with custom environment variables, Grace can create wrapper scripts: small scripts that set the variables first and then run Claude Code. For permissions, she uses `.claude/settings.json` files containing allow/deny lists, which spell out what is permitted and what is blocked.

One caution applies to those lists. Wildcard patterns (`*`) don't always match as expected, so Grace should test the permissions thoroughly before relying on them across the company.